**Getting a recurring alert summary to post in the right room**

Each shift, a site reliability engineer asks Claude by hand to look over the alerts, then pastes the answer into the team's on-call channel. He wants it to appear there on its own.

Claude Tag (Claude in Slack) handles standing work like this with routines, and a routine belongs to a channel. You set it up in the channel where it should post, and it runs with that channel's connections, the tools an admin linked for the channel. The engineer therefore writes the request in the on-call channel itself:

```text
@Claude every 6 hours, check #alerts and post one line per item: 🔴 needs a person, 🟡 watch, 🟢 fine. Skip 🟢 unless something changed.
```

If the routine needs a particular tool, the on-call channel must have been granted that access, because the routine runs with the channel's connections.